# Comparison: Admin API Key Versus `org:admin` Profile in the Anthropic Terraform Provider

Two credentials handle much of the organization-level work in the Anthropic Terraform provider: an Admin API key and an `ant` CLI profile that has the `org:admin` scope. They overlap, but they aren't interchangeable.

| Resources | Admin API key | Profile with `org:admin` |
| --- | --- | --- |
| Workspaces and workspace members | Accepted | Accepted |
| External keys and external storage | Accepted | Accepted |
| Organization webhooks | Accepted | Accepted when tied to the default workspace |
| Service accounts and federation | Not listed | Required |
| Telemetry destinations | Can read, but can't create, change, or delete | Required |

Webhooks are the case where the key has the simpler requirement, since the profile must meet the extra default-workspace condition. Service accounts, federation, and telemetry destinations go the other way and call for the profile.

## Making sure the intended credential is picked

A machine may hold both kinds of credential, so the lookup order decides which one a provider block uses. With the default `platform`, the block takes the first credential that is set. An `api_key`, `auth_token`, or `profile` written in the block comes first. After that, the provider looks at `ANTHROPIC_API_KEY`, then `ANTHROPIC_AUTH_TOKEN`, then the profile that `ANTHROPIC_PROFILE` names, then the workload identity federation variables, and finally the `ant` CLI's active profile.

An `org:admin` profile that is merely the active profile ranks last, so a set `ANTHROPIC_API_KEY` takes precedence over it. Naming the profile in the block puts it first.